**Our company mostly sends DPAs to vendors. Does the privacy-legal interview cover the same ground for us as it does for processors?**

It does, from the other direction. When your company is the controller sending DPAs (data processing agreements) to vendors, the cold-start interview in the privacy-legal plugin (Anthropic's claude-for-legal repository) asks the "same questions, opposite polarity." Rather than what you will agree to, the question is what you *require* from vendors on topics like audit rights, breach notification, subprocessor approval, data location and deletion on termination.

The interview also asks about the one thing in a DPA that makes you say no: the single term that is an automatic reject.